**I've got a huge pile of old chats on claude.ai. Do I really have to remove them one by one?**

You can delete several at once on the web version of Claude, on consumer plans such as Claude Free and Claude Pro. Go to your recent chats. Before selecting anything, pick the "Chats" tab in your library, or set Type to "Chats" (on Recents if you see tabs). That step keeps "Select all" from picking your artifacts too.

Next, hover over a conversation, click the "⋮" button on the right side and click "Select." Tick the checkboxes on the left of the other conversations you want gone, or click "Select all" at the top. Click "Delete," then click "Delete" again in the confirmation prompt.